A budget for a Claude API project that uses batches or prompt caching needs more figures than a model's base input and output prices. It also needs the batch discount and the caching rates, and cache reads are not priced the same on every model. All of these numbers belong to the complete Claude pricing, which Anthropic publishes on the Pricing page of the Claude Platform docs.